Turning a written description into a ready-to-use app, then adjusting it by continuing to talk with Claude, is the two-step pattern that one Claude marketplace listing describes. The user first explains the app they have in mind, receives a generated version, and shapes it further in the same conversational way. The listing that makes this claim belongs to the Jotform App Builder connector.